**Q: We're comparing model providers for a developer product. What reasons did JetBrains have for picking Claude, and why through Amazon's service?**

JetBrains evaluated multiple AI models and selected Claude in Amazon Bedrock on two grounds, according to Anthropic's customer case study. The first was Claude's performance in code-related tasks. The second was the set of benefits of Amazon Bedrock itself, which is the fully managed service from Amazon Web Services (AWS). One specific benefit was Bedrock's Converse API, whose minimal customization requirements created substantial development efficiencies for JetBrains. The case study added that Bedrock let JetBrains benefit from AWS's robust and secure infrastructure as a foundation for its AI-enhanced development tools and the Junie coding agent.